Scheduling social posts in HubSpot through Anthropic's small-business plugin depends on three things: a HubSpot plan at Marketing Hub Professional level or higher, API calls sent to `https://api.hubapi.com`, and a Bearer token for authentication (either OAuth 2.0 or a private app token). These requirements open the HubSpot Campaign Staging Reference, which belongs to the plugin's canva-creator skill in the anthropics/knowledge-work-plugins repository on GitHub.